**Claude ran my iOS app, but no device screen appeared**

When Claude runs an iOS app and no live device screen shows up beside the conversation, suspect either intent or tooling. On the intent side, the request may not have registered with Claude as a wish to run or test the app. On the tooling side, Apple's simulator tools, which come from Xcode, may not be present on the Mac. Either one can keep the iOS Simulator pane of Claude Code Desktop (public beta, macOS) from opening.